A paralegal at a staffing platform is screening a shift-matching system. It might be a technical improvement, or it might be an abstract idea run on a computer, and she would like a firm ruling so she can close the file.

On close questions like this, the invention-intake skill in Anthropic's claude-for-legal ip-legal plugin tells Claude to defer. Section 101 is the US standard for subject-matter eligibility, which asks whether an invention is an abstract idea, law of nature or natural phenomenon. Anything borderline under Alice/Mayo gets a 🟡 with the note "§ 101 — route to specialist for Alice/Mayo analysis." The skill's reasoning is that § 101 is where practitioners routinely disagree and where a non-specialist's confident call ages badly. Her practical route is the memo's option to send the matter to outside counsel, for which Claude offers to draft the transmittal.